**Q: As I understand it, the example deployment-orchestrator agent has five phases, and the rollback one doesn't run every time. Is that correct?**

That is correct on both counts. The deployment-orchestrator agent in the sample `enterprise-devops` Claude Code plugin, from the plugin-structure skill of Anthropic's plugin-dev plugin, numbers five phases under its Orchestration Process heading, in this order:

1. Planning
2. Validation
3. Execution
4. Verification
5. Rollback

The fifth is marked "(if needed)", the only phase to carry that condition. Validation and Verification are separate steps despite their similar names: Validation comes before Execution and includes pre-deployment tests, while Verification comes after it and ends by confirming deployment success.